`respx`, `pytest-httpx` and `vcrpy` stub HTTP by patching `httpx`, and Sentry's `httpx` integration and OpenTelemetry's `HTTPXClientInstrumentor` observe it the same way. Once a project is on the `anthropic` Python SDK 1.x, which sends requests through the fork `httpx2`, all five lose sight of the SDK's traffic. They continue to import without error and nothing fails loudly, so the loss is silent. Calling `httpx2.alias_httpx()` before they or `httpx` are imported is the remedy.